**Unique keys without explicit checks**

When an MCP (Model Context Protocol) server asks a client for input during a tool call, each request has to be distinguishable from the others. One design would have sent a lone object and relied on something inside it, for instance the ID of an elicitation request, leaving SDK and application code to check for conflicts. The authors of SEP-2322 (Multi Round-Trip Requests, created 2026-02-03) preferred a shape that enforces key uniqueness structurally, so they made `inputRequests` a map. That proposal is now Final and preserved as a record of the accepted design.